**Q: Does a Claude Code plugin run stuff on my machine, and with whose permissions?**

It can, and whatever it runs, it runs as you, with your permissions. Two components matter most here. MCP servers, the tool servers a plugin defines, run alongside each session in which the plugin is enabled. Hooks, the commands Claude Code runs at lifecycle points such as after every edit, fire whenever their events occur. Neither depends on you deliberately using the plugin in that session, because an enabled plugin is part of every session. For that reason, review a plugin's security and whether you trust it before installing it, not afterward.